**An organization's link in the Verification Portal**

The link between a Claude organization and its company, made in Anthropic's Verification Portal, is a requirement for that organization to use Enterprise Frontier Safeguards (EFS, in beta) on Claude Platform. An unlinked organization has no access to EFS. Once the link exists, the company can't remove it by itself. A company may also pick a new organization during setup, and in that case the portal usually creates it at the moment the company accepts the EFS terms.